A greenhouse operator wants daily crop reports from Claude, each built on the same long planting handbook. The developer copies a Python example from an old blog post that promises cheaper repeated prompts, and the script stops immediately:

```text
AttributeError: 'Beta' object has no attribute 'prompt_caching'
```

The blog post calls prompt caching, which reuses a repeated prompt prefix, through an outdated path. In the Anthropic Python SDK this error typically comes from outdated code examples or appears after an SDK upgrade. Prompt caching is available on `client.messages`, without the beta prefix. The outdated call looks like this:

```python
client.beta.prompt_caching.messages.create(**params)
```

The fix is to replace it with:

```python
client.messages.create(**params)
```

Caching on the Messages API is opt-in, so the request still needs `cache_control`. The easiest form is `cache_control={"type": "ephemeral"}` at the top level of the request.